**My Claude plugin already references our MCP server. Submitting the plugin to the directory covers the server too, right?**

Don't treat it as covered. When you publish to Anthropic's directory, the catalog at claude.ai/directory where people add plugins and connectors, submit your MCP server as a connector as well, even though the plugin points to that same server. The publishing step has three parts: submit the plugin, submit its MCP server as a connector, and maintain the listing afterward. Anthropic checks each submission before it is listed. A plugin that has no MCP server, such as one made only of skills, has no connector to submit.